# How to install dependencies when a repository joins a Claude Code session

The `DirectoryAdded` hook event in Claude Code exists for preparing a newly added repository. It runs after you add a working directory mid-session with `/add-dir`, or after an SDK client adds one with the `register_repo_root` control request.

**1. Choose a matcher.** For this event the matcher filters on how the directory arrived. Use `slash_command` for `/add-dir` and `register_repo_root` for the SDK control request.

```json
{
  "hooks": {
    "DirectoryAdded": [
      {
        "matcher": "slash_command",
        "hooks": [
          {
            "type": "command",
            "command": "/path/to/prepare-repo.sh"
          }
        ]
      }
    ]
  }
}
```

**2. Read the input.** A command hook gets JSON on stdin. Besides the common input fields, it contains `directory`, the absolute path that was added, and `source`, which is `"slash_command"` or `"register_repo_root"`. This script handles an npm project:

```bash
#!/bin/bash
DIR=$(jq -r .directory)
if [ -f "$DIR/package.json" ]; then
  cd "$DIR" && npm install
fi
```

**3. Account for the sandbox.** Claude Code refreshes sandbox and permission state before firing the event, so sandboxed tools can already see the new directory. The hook command itself runs unsandboxed, which means the `npm install` above executes outside the sandbox.

**4. Account for timing.** The add finishes immediately and Claude Code doesn't wait for the script. It runs in the background with the default timeout of 600 seconds, so the install may still be running when the directory is already in use. The hook has no decision control and can't block the add, and a `continue` field in its JSON output is discarded.